Work in regulatory affairs, regulatory intelligence, medical affairs, quality assurance or medical research is the intended use of one Claude marketplace plugin, as is work in life sciences, pharma, biotech and drug development. Those nine fields appear on the listing of Arca Life Sciences, which the marketplace shows as Arca FDA, Trials & PubMed, a free search of public regulatory, clinical and scientific records.